**Authenticating a Zoom Linux bot with a JWT**

After initialization and before joining a meeting, a bot built on the Zoom Meeting SDK for Linux authenticates with a JWT generated from its SDK credentials. The Meeting SDK Linux guide in the partner-built Zoom plugin for Claude labels this step stable across versions. The bot stores the token in the `jwt_token` field of an `AuthContext`, creates the auth service with `CreateAuthService`, and finishes by passing the context to `SDKAuth`.

```cpp
AuthContext auth_ctx;
auth_ctx.jwt_token = getJWTToken();  // Generate from SDK credentials
CreateAuthService(&auth_service);
auth_service->SDKAuth(auth_ctx);
```